**Q: We run some jobs on AWS and some on Google Cloud, and their docs talk about "OIDC tokens". Is that what Claude Platform's federation feature wants?**

Yes. Workload Identity Federation (WIF) on Claude Platform needs an identity provider, meaning a service that gives your workload a signed token saying what it is. Many platforms call these OIDC tokens. AWS and Google Cloud both issue them, and so do GitHub Actions and Kubernetes, so any of the four can fill the role. WIF then lets the workload call the Claude API with short-lived tokens. The identity provider is a hard requirement: a job on a host that issues no such token should use a Developer API key instead.